Editing claims in real time before payment is a different job from looking back over a body of claims to generate leads for a special investigations unit (SIU). Anthropic's Claude for Healthcare plugin includes a skill that does the second job and explicitly not the first. Whatever it flags is only an indicator, left to people to investigate. The retrospective tool in question is the fraud-detection skill.